**Q: Picking a region for our CMEK key for Claude Enterprise. Does the choice matter, or is any region fine?**

It matters for speed. On Claude Enterprise, and on Claude Platform as well, Anthropic processes all encryption operations for customer-managed encryption keys (CMEK) in US regions. You are allowed to keep the key outside the US, but that costs some latency, because every wrap or unwrap of a data key is a round trip between Anthropic and your key management service (KMS). The setup page for each KMS (AWS KMS, Google Cloud KMS, or Azure Key Vault) names the regions with the lowest latency, so start your choice from that list.